Noor is coding validation rules for a review tool at a fintech company. When a colleague marks a flagged message, should the tool force them to say which policy was broken? And what happens to that field if the message was fine?

In the Claude platform's beta Compliance API, a conclusion on one message is a `BetaComplianceReviewVerdictParam`. Its `policy_category` field names the policy category that the message violated, chosen from the values that the request's `policy_categories` accepts. With a `determination` of `violation` it is optional. With `no_violation` it should be left out.

```json
{
  "determination": "violation",
  "item_id": "<item_id of a transcript>",
  "policy_category": "cyber"
}
```

Noor's tool offers the category picker without requiring it for violations, and omits the field for `no_violation`.